**Q: I'm in two Claude orgs: our API org and one that's just on a Claude subscription. Approving our app never asked me to pick. Shouldn't two orgs trigger the picker?**

Only Claude Platform organizations count toward that. An organization with nothing but a Claude subscription isn't treated as one, so the Linked billing approval page sees you as a member of a single Claude Platform organization. When a person belongs to just one, the page leaves out the **Select an organization** screen.

For support, this means that some customers will never see the picker, and walkthroughs should describe it as a screen that may not appear. Linked billing is part of Claude Platform OAuth, currently a beta whose behavior can change.